**How to set credential access for both Claude Desktop and terminal sessions of Claude Code**

Claude Code's Bash sandbox limits the shell commands Claude runs, and on macOS, Linux, and WSL2 with v2.1.341 or later it hides common credential locations such as `~/.aws` from them. Sessions in Claude Desktop's **Code** tab don't all follow that default. In some of them, sandboxed commands can read those locations even when `sandbox.credentials.preset` is `"standard"`. Which Desktop sessions hide them can also change, so state your intent for each location instead of relying on what works today.

1. List the locations you need hidden and the ones your commands need to read. Do this even if your sandboxed commands currently run without trouble.
2. Open `~/.claude/settings.json` on the machine that runs the session. Entries there apply to Desktop sessions and terminal sessions alike.
3. For each location to hide, add a `deny` entry for its path to `sandbox.credentials.files`. Examples of paths are `~/.aws` and `~/.claude/.credentials.json`.
4. For each location that is hidden by default but that commands must read, add its exact path to `sandbox.filesystem.allowRead`.
5. If your organization restricts `allowRead` to managed settings, ask your administrator to add the entry from step 4.

There is also a broader switch. Setting `sandbox.credentials.preset` to `"none"` in your user settings turns off the whole default list, not a single location. When one tool needs one path, the `allowRead` entry is the narrower change. With either approach, a repository you trust can still read these locations through hooks, MCP servers, and anything else that runs outside the sandbox.